**Q: Tool definitions for Claude on Amazon Bedrock look like a wall of JSON. How do I read one?**

A: Split it into two parts. At the top are the tool's name and description, which help Claude understand when to use the tool. Below them is the actual schema, which describes the function's arguments in detail.

Take a weather tool as an example. The top part holds the name `get_weather` and a description of what the tool does. The bottom part, under `inputSchema`, states that the function requires a `location` argument. So the first part addresses the question "when is this tool the right one?" and the second addresses "what information does it need, and in what format?"